**Test plan for a Python client of the Get chat messages endpoint**

The client under test reads one claude.ai chat from the Compliance API (Claude Enterprise only) and lists what to download. Its core helper pairs every identifier with the array that supplied it:

```python
def targets(message):
    for array in ("files", "generated_files"):
        for entry in message.get(array) or []:
            yield array, entry["id"]
    for entry in message.get("artifacts") or []:
        yield "artifacts", entry["version_id"]
```

**Case 1: `null` arrays.** Build a message with `id`, `role`, `created_at` and `content`, and set `files`, `generated_files` and `artifacts` to `None`. The API can return `null` for any of the three, so the helper must yield nothing and raise nothing.

**Case 2: mixed prefixes.** Put `claude_gen_file_01TbR8wAcCeFhJkLnPqStUvX` and `claude_file_01Qm7RzKdTgWnYbVx3HcLpE5` in one `generated_files` array. Both must come out labeled `generated_files`. For downloads and metadata, IDs are opaque strings and their origin selects the endpoint. A prefix counts only when deleting files that Claude gave a user, which this helper does not do.

**Case 3: artifact identifier.** An `artifacts` entry must yield its `version_id`. File entries are downloaded by `id`, but the artifact content endpoint takes the version.

**Case 4: a revised artifact.** Supply two assistant messages that share an artifact `id` and differ in `version_id`. Expect two targets, because a document revised over several assistant turns gets a new `version_id` for each revision while its `id` stays the same.

**Case 5: both fetch modes.** Run once without `limit`, when the whole message set arrives in one response. Run again in the mode meant for very long chats, with `limit`, `after_id` or `before_id`, using fixtures that include `has_more`, `first_id` and `last_id`.